**Q: We generate memory store names from project titles, and some are long or pasted in with odd invisible characters. What are the rules when I rename a store on Amazon Bedrock?**

Two rules apply to the `name` body parameter of the beta Update a Memory Store endpoint (`POST /anthropic/v1/memory_stores/{memory_store_id}`) for Claude Managed Agents on Amazon Bedrock. The length has to fall between 1 and 255 characters, and control characters aren't allowed. For your pipeline, that means stripping control characters, trimming anything past 255, and never sending an empty string.

The parameter is optional and typed as a string or null. A rename request body is simply:

```json
{"name": "Billing Project Notes"}
```

Sessions created after the rename see the new name in the store's directory under `/mnt/memory/`.